**Protection for unsaved work in Claude Code worktrees**

Removing a git worktree that might still contain unsaved work began to require a question to the user in Claude Code 2.1.327, released November 17, 2026. If no one could answer, or the session ran in don't-ask mode, Claude Code refused the removal, unless bypass permissions mode, auto mode or an allow rule permitted it. The tool whose behavior changed is `ExitWorktree`.